**Keeping AWS environment variables away from other processes**

You may want Claude Code on Amazon Bedrock to use a particular AWS profile without that choice leaking to other processes. Claude Code settings files address this, since they can carry environment variables for Claude Code to use. An entry for a profile named `myprofile` looks like this:

```json
{"env": {"AWS_PROFILE": "myprofile"}}
```

The mechanism is the `env` block of the settings file, shown here holding `AWS_PROFILE`.